An instructional designer has built an animation in Claude that explains how her company's warehouse scanners work. It moves well, but it has no narration, no music and no footage around it, so it does not yet feel ready to show new hires.

If the animation was made in Claude Motion, she can export it to Runway and finish it there. Runway's Claude Marketplace listing presents this as "Finish what you start in Claude": animations go from Claude Motion to Runway, where generated footage, voiceover and music can be added. Runway Creative is an AI platform for generating and editing video, images and audio, which covers each of the elements her animation lacks. The direction of the handoff is from Claude Motion into Runway. The animation is created in the first tool, and the footage, voice and soundtrack are added in the second.